**How a thread's setup can block late results**

The way a Claude Messages API message thread was set up affects whether it takes late results, the async tool results delivered for calls made earlier. If the thread begins at a `compaction` block, expect a late result to fail. If a server tool is among the thread's `tools`, expect failure for a late result sent once a response has ended the turn. In both situations the API's answer is a 404 error carrying the code `thread_not_found`.